`html` attachments open in a sandboxed, scrollable iframe in `build-report.mjs`, the claude-api skill's full viewer for evals of Claude apps. The other supported kinds have their own treatment: `pdf` uses the browser's native viewer, `image` and `svg` are drawn inline, and `json` and `text` are placed in a `<pre>` element. Every attachment comes with a Hide/Show toggle. None of this display exists in the lite report, which links to trace files instead.